**`ant beta:worker poll` and other ready-built workers**

`ant beta:worker poll` is one of several prebuilt environment workers, the processes that claim sessions and run tool calls for Claude Managed Agents self-hosted sandboxes (beta) on the Claude API. The Python, TypeScript and Go SDKs each include one as well. Sandbox providers, among them Cloudflare, Daytona and Modal, publish platform guides of their own. Claude Models on Google Cloud (Anthropic managed) differs: there you write the worker yourself, and it calls the Environments Work endpoints.

```bash
ant beta:worker poll --workdir /workspace
```